**Our brokered Entra sign-in says "The OS identity broker is unavailable." Did I get the app registration wrong?**

Look at the device first. In Claude Desktop on 3P, that error means the computer doesn't meet the device preparation requirements for the OS identity broker, the operating system's built-in Microsoft sign-in component. On Windows the broker is Web Account Manager (WAM), and you should confirm that the device is Microsoft Entra joined or registered. On macOS, confirm that the Intune Company Portal app is installed and the Enterprise SSO configuration profile is deployed.

Two app registration mistakes have their own error codes. `AADSTS7000218` means **Allow public client flows** is set to No. `AADSTS50011` or `AADSTS900971` means the platform's broker redirect URI is missing or doesn't match exactly.